`inference.credentials.assertion.auth.ca_file` and `inference.credentials.exchange.ca_file` each hold the path of a PEM file containing certificate authorities that a self-hosted Claude Managed Agents server trusts. The first covers the assertion callback, the HTTP endpoint that returns a signed assertion. The second covers the OAuth token endpoint, where the assertion is exchanged for a model gateway token. Neither has a default, and both apply only with `inference.credentials.supplier: oauth_exchange`.